# Choosing Among the Latest Claude Models: A Decision Guide

Anthropic's current lineup has four models: Claude Fable 5.2, Claude Opus 5.6, Claude Sonnet 5.6 and Claude Haiku 5.5. Each of them accepts text and images, produces text, works in multiple languages and supports tool use. Because those capabilities are shared, the decision turns on the kind of work and the speed it needs.

**You have no strong signal either way.** Begin with Claude Opus 5.6. It is designed for long-running agentic coding and knowledge work, and it is the recommended starting point for most workloads.

**The task involves demanding reasoning or long-horizon agentic work.** Pick Claude Fable 5.2. It is also the next step when your evals on Claude Opus 5.6 still fall short at higher effort.

**You need speed and intelligence together.** Claude Sonnet 5.6 offers the best combination of the two.

**You run a large volume of latency-sensitive requests.** Claude Haiku 5.5 targets jobs such as classification, extraction and routing.

| Model | Comparative latency |
| :-- | :-- |
| Claude Fable 5.2 | Moderate |
| Claude Opus 5.6 | Moderate |
| Claude Sonnet 5.6 | Fast |
| Claude Haiku 5.5 | Fastest |

These ratings compare the four models with one another. The latency of a real request varies with the length of the prompt, the length of the output and the thinking effort.

One check comes before committing to either of the Moderate-latency models. If your organization uses zero data retention, review the data retention requirements before you select Claude Opus 5.6 or Claude Fable 5.2.